**`thinking: { type: "adaptive" }` versus no `thinking` field**

`thinking: { type: "adaptive" }` selects adaptive thinking in a Claude API request. On Claude Opus 5.6, Claude Sonnet 5.6, Claude Opus 5.5 and Claude Opus 5, writing it and dropping the field are equivalent. The equivalence does not extend back to Opus 4.8 or Opus 4.7, where a missing `thinking` field meant no thinking. This TypeScript request therefore runs adaptive thinking although it never mentions it:

```typescript
const response = await client.messages.create({
  model: "claude-opus-5-6",
  max_tokens: 16000,
  messages: [{ role: "user", content: "What is 27 * 453?" }],
});
```